With a freshly tuned prompt for her Claude-powered meeting-notes summarizer, a developer feels tempted to retest every model and effort combination from scratch, since the old scores came from the old prompt.

An eval-driven cost-reduction search keeps this check much smaller. The re-probe after the prompt climb (Step 4) covers one cell, meaning one pairing of model tier and effort level, and does not re-open the search. She picks either one effort notch lower or one tier lower at the effort that just passed, and runs it with the new prompt.

Two outcomes are possible. If the cell passes at a cost below the incumbent's, where the incumbent is the configuration she currently holds, it becomes the configuration that the final confirm run tests. If it does not, the incumbent stands and goes to the confirm. Either way, she moves on to Step 5 after that single probe.